**Q: My request uses `between_tools` thinking and my backup model doesn't support that type. If I leave `thinking` off the fallback entry, I believe thinking simply gets turned off for the retry. Is that so?**

Yes, as long as the backup model supports `disabled`. In the Claude API's beta Messages API, a `fallbacks` entry names a substitute `model` tried after the requested model declines for policy reasons. With the `server-side-fallback-2026-07-01` beta header, when the entry omits `thinking`, the request's thinking `type` is `between_tools`, and the entry's `model` doesn't support `between_tools`, the attempt uses `disabled` if that model supports it. If the model supports neither, the attempt uses the thinking `type` that the model uses when a request leaves out `thinking`.